**Q: If a contract hits our deal-breaker, vendor-agreement-review still goes through every other clause, doesn't it?**

It doesn't. Your playbook names one deal-breaker to check first, and when the contract contains it, the skill tells Claude to flag it at the top of the memo and stop the detailed review. The skill, part of the commercial-legal plugin in anthropics/claude-for-legal, explains with an example: "There's no point spending 30 minutes on liability caps if the agreement gives the vendor rights to use customer data for training." That clause is an illustration; the deal-breaker that counts is the one set in your team's playbook at `~/.claude/plugins/config/claude-for-legal/commercial-legal/CLAUDE.md`.